An empty, short or half-finished result from a Claude API request with a JSON schema can be caused by the token limit, even if the response ended below that limit. Structured output cut off in this way can stop early and might fail to conform to the schema. The response identifies this case with a `stop_reason` of `"max_tokens"`.